**Q: Onboarding packet in hand. Where do I start with Claude's Operations plugin, and what comes out?**

Start with kyc-doc-parse. This skill, one of two in the Operations plugin in the Claude marketplace, is meant to be used as the first step of KYC ("know your customer") screening. It takes an investor or client onboarding packet and parses it into structured KYC fields covering five areas:

- identity
- ownership
- control
- source of funds
- document inventory

The result is a parsed onboarding record. Assigning a risk rating is the job of the plugin's other skill, kyc-rules, which is meant to run after kyc-doc-parse.